Archive Federation Rule, the beta Claude API endpoint `POST /v1/organizations/federation_rules/{federation_rule_id}/archive`, accepts two optional headers. The `anthropic-version` header is a string, and the `anthropic-beta` header is an array of AnthropicBeta values. A successful call answers with HTTP status 200 and a `BetaFederationRule` object, which represents the authorization rule binding an external OIDC identity to Anthropic.